Keeping the access token away from the AI is one of the security points claimed for the connector that links Claude to Voltn, a European file sharing and collaboration platform. The token remains on the server and the AI is never exposed to it, according to the Voltn connector's listing in the Claude marketplace.